Before pointing a Claude model at a browser or desktop, check its ID by family. Four Opus IDs qualify: `claude-opus-5-6`, `claude-opus-5-5`, `claude-opus-5`, and `claude-opus-4-8`. Sonnet has three, `claude-sonnet-5-6`, `claude-sonnet-5-5`, and `claude-sonnet-5`, while Haiku has only `claude-haiku-5-5`. Fable contributes `claude-fable-5-2`, `claude-fable-5-1`, and `claude-fable-5`, and Mythos adds `claude-mythos-5-2`, `claude-mythos-5-1`, and `claude-mythos-5`. Together they make up the supported models for the beta browser and computer toolsets in the Anthropic Python and TypeScript SDKs.